**Q: I set `snapshot` to false in my Claude Agent SDK app during development and it's handy. Any harm in shipping it like that?**

Yes, keep recording on in production. With `snapshot` set to false, Claude Code stops reusing the system prompt recorded on the session's first request and rebuilds it on every request. Resuming a session with a different `append` or custom prompt then has two costs. The next request can't reuse the session's prompt cache. And if the API enforces preserved thinking, Claude loses its thinking from earlier turns.

Turning recording off is meant for iterating on wording. When a production session needs new instructions, send them in the next user message or return them as `additionalContext` from a `UserPromptSubmit` or `PostToolUse` hook.